**A customer comes back, but no callback arrived**

Sometimes a person who was sent to link their Claude organization to your app returns to your product while your redirect URI has received nothing. Claude Platform OAuth linked billing (beta) has three explanations. The person may have closed the approval page. More than 10 minutes may have passed since the `request_uri` was created. Or that single-use `request_uri` had been used before. The second and third leave the person on an error page with no redirect. No signal reveals which one occurred, and no connection is made. Restart the approval with a fresh pushed authorization request.